A developer building a bug-triage bot in C# sends a message to an agent session, then starts listening for progress. The first lines of the agent's reply never show up, and short turns seem to produce nothing at all.

The cause is ordering. In Claude Managed Agents (beta, under `client.Beta`), a session's event stream uses server-sent events (SSE) and delivers only events that occur after it connects. Calling plain `StreamStreaming` early doesn't fix this, because it doesn't connect until you start reading it. Open the stream through `WithRawResponse`, await it, and only then send:

```csharp
using Anthropic.Models.Beta.Sessions.Events;

var events = client.Beta.Sessions.Events;
using var stream = await events.WithRawResponse.StreamStreaming(session.ID);
await events.Send(session.ID, new()
{
    Events = [new BetaManagedAgentsUserMessageEventParams
    {
        Content = [new BetaManagedAgentsTextBlock { Text = "Triage the failing login test" }],
    }],
});
```

With this order, the bot is already connected when the agent begins working on the message.